**Which terminations does the employment-legal plugin consider high-risk, and what does it do with that list?**

The cold-start interview in the employment-legal plugin, from Anthropic's claude-for-legal repository, asks "What makes a termination scary?" and raises four flags. The first is a recent complaint involving harassment, discrimination or whistleblowing. The second is a recent return from protected leave, and the third is protected class combined with thin documentation. The fourth is open-ended: anything else that has caused you trouble before. Your answers feed /termination-review, which checks every future termination memo against these flags before the skill concludes.